Marcus, a platform engineer, can't tell whether his plugin loaded, so he has been asking Claude in chat what it can do. His team runs agents in both TypeScript and Python.

The Claude Agent SDK reports this in the init message, a system message listing what the session has loaded. Inside a TypeScript `query()` loop, the lists are direct properties:

```typescript
if (message.type === "system" && message.subtype === "init") {
  console.log(message.plugins, message.skills, message.slash_commands);
}
```

Python delivers them in the `data` of a `SystemMessage`, imported from `claude_agent_sdk`:

```python
if isinstance(message, SystemMessage) and message.subtype == "init":
    print(message.data.get('plugins'))
    print(message.data.get('skills'))
    print(message.data.get('slash_commands'))
```

The three values show loaded plugins, available skills and available commands. Plugin skills appear with their plugin prefix, such as `my-plugin:greet`. The SDK skips nonexistent plugin paths while the session continues, so this check is how Marcus confirms each one.